A lab manager in a materials group had dozens of old conversations in Anthropic's separate science app but needed only three active projects going forward. She asked whether bringing those into Claude meant taking everything, and whether it would remove them from her workstation.

Neither is the case. Anthropic's changelog entry of December 2, 2026, which announced that Claude Science (beta) was moving into Claude on the web and desktop app, says that users of the standalone Claude Science app choose which chats, projects, and artifacts to copy over to Claude. Nothing moves automatically, so she can select only the three projects. The entry adds that an admin may need to turn this on, so she might have to ask hers first. Because the items are copied, the originals stay where they are, on her workstation.